A determined member can get content to Claude without the organization's AI security server ruling on it as an upload. Some Claude products and some routes for content lie outside the screening, which handles only part of the uploads on claude.ai. For that reason the file check, an Inference hooks feature in beta for Claude Enterprise, can't be treated as a hard boundary.